`customToolUseID` links a custom tool's output to the request that triggered it in a Claude Managed Agents session. In the Claude PHP SDK it is a key of the `user.custom_tool_result` event, set to the `id` of the `agent.custom_tool_use` event, while `content` carries the output as text blocks. Before running the tool, inspect the request's `evaluated_permission`: an `ask` needs confirming first, and a `deny` gets no run and no reply.

```php
// $event is the agent.custom_tool_use event
$client->beta->sessions->events->send(
    $session->id,
    events: [
        [
            'type' => 'user.custom_tool_result',
            'customToolUseID' => $event->id,
            'content' => [['type' => 'text', 'text' => 'All 42 tests passed.']],
        ],
    ],
);
```